**Can teammates just browse to port 8400 on the box over http:// and sign in to the self-hosted Claude Managed Agents console?**

Not from other machines. Over plain HTTP, console sign-in works at two addresses only: `localhost` and `127.0.0.1`. Any other hostname or IP address needs HTTPS.

You get HTTPS by placing a proxy that terminates TLS in front of port 8400. Teammates then open the server's HTTPS address, for instance `https://cma.example.com/`, and click **Continue with SSO**. The proxy is one of three parts of the administrator's sign-in setup, alongside single sign-on and adding the console's address to the identity provider application.